Before an investment committee vote, a principal keeps hearing the same questions: what if the fund pays more going in, borrows less, sells at a lower price, or sees slower growth? The `/returns` slash command, part of the private-equity plugin in Anthropic's anthropics/financial-services GitHub repository, addresses those four variables. It tells Claude:

```
Load the `returns-analysis` skill and model PE returns with sensitivity across entry multiple, leverage, exit multiple, and growth scenarios.
```

PE means private equity. The purchase price maps to the entry multiple, the borrowing to leverage, the sale price to the exit multiple, and the pace of the business to growth scenarios. Claude is directed to load the `returns-analysis` skill for the modeling. According to the repository's README, every output is staged for human sign-off.